**How many words fit in a million Claude tokens?**

*My rule of thumb has been 750k words per 1M tokens. Can I size inputs for Claude Opus 5.5 that way?*

That estimate is outdated for newer models. About 750k words per 1M tokens applies to Claude models that predate the current tokenizer, the component that splits text into tokens. The current tokenizer arrived with Claude Opus 4.7, and on it 1M tokens holds roughly 555k words, or about 2.5M Unicode characters.

For the 1M-token context window of Claude Opus 5.5, plan around 555k words. A 700k-word corpus looks as if it fits under your old rule, yet it exceeds the current estimate. All of these figures are approximations.